An organization can choose a default Claude artifact for an artifact type, such as a default design system, and can later clear that choice. Doing so leaves both of the artifacts named in the record unmodified. The Compliance API feed (`GET /v1/compliance/activities`) shows the direction of the change in `action` (`"set"`, `"cleared"` or `"unspecified"`) and whose default it was in `scope` (`"org"` or `"unspecified"`). The record is a `ClaudeArtifactTypeDefaultUpdated` object with the type `claude_artifact_type_default_updated`.